**Saying which profile an enrollment URL is for**

An ID that begins with `uprof_` identifies a user profile, and that ID is how a request tells the beta User Profiles API whose enrollment URL to create. It goes in the path, between `/v1/user_profiles/` and `/enrollment_url`, as the string parameter `user_profile_id`. Create Enrollment URL (`POST /v1/user_profiles/{user_profile_id}/enrollment_url`) has no other path parameter. The resulting link sends the profile's end customer to the Verification Portal from Claude Platform on AWS, while Claude API integrations use an action URL.